**Bundle attachments are fixed once set, so sharing a channel can't alter them. Correct?**

*Our design channel is going to be shared with a second Slack workspace, and I'd planned to leave Claude Tag alone.*

That assumption doesn't hold. Sharing a Slack channel with another workspace changes which Bundles apply in that channel. Bundles are the named sets of access, such as connectors, repositories, plugins, credentials and domains, that Claude uses in a channel or across a workspace.

If you manage attachments with the Claude Tag API (beta, Claude Enterprise organizations only), treat shared channels as a separate case. Review which Bundles apply to the design channel as part of the sharing change, because the set from before sharing isn't guaranteed to carry over.